Spinning up an environment for a crossword clue generator currently takes two calls: one makes the Claude workspace and another points it at the company's Google Cloud Storage bucket. One call can do both. With Enterprise Frontier Safeguards (EFS, in beta), an Admin API Create Workspace request accepts the same `inference_data_privacy` settings as an update, meaning `safeguards_storage` of type `external` with the activated bucket's `external_storage_id`, and `human_review` of type `disabled`. The workspace is created with the bucket attached. It uses EFS even when the organization has Legacy Zero Data Retention (ZDR).

One response needs special handling in the script. `workspace_created_incomplete` means that the workspace exists already, so the request must not be sent again. An attach also doesn't take effect right away, so confirm that objects arrive before sending traffic that must be stored in the bucket.